At an architecture firm on Claude's Team plan, a project lead has heard that Claude can divide related work and run the parts side by side. He asks the office IT coordinator who can switch it on and where.

The feature is the new Projects, in which Claude runs related work as parallel threads. Anthropic's changelog entry of November 30, 2026 put it in beta on Team and Enterprise plans, and it names the role and the location: an Owner can turn on Projects in Organization settings > Projects. If the coordinator holds the Owner role, she opens Organization settings, goes to Projects, and turns it on there. Otherwise she passes the request to someone who is an Owner. Eligibility and setup are covered in the admin Help Center article.